An epidemiologist has a folder of two thousand emergency department notes. The run that worked for her pilot of twenty notes clearly will not fit them all in one call.

The clinical-note-extract skill in the healthcare plugin of Anthropic's anthropics/healthcare repository has a limit on its workflow path: note text rides inline in `args`, so a call tops out at a few dozen notes. For larger corpora it uses a script instead:

```
bun <this skill dir>/scripts/batch.ts <notes-dir> <schema.json> records.jsonl
```

The script reads the files in trusted code and spawns one tool-disabled extraction per note, using the same rules as the workflow. Her notes folder goes in as `<notes-dir>` and her field definitions as `<schema.json>`. Once it finishes, work resumes at the validation step, which runs over the resulting `records.jsonl`.